**What Claude Code stores when you add an MCP server**

An MCP (Model Context Protocol) server gives Claude extra tools, for example tools that find and book meeting rooms. One command, `claude mcp add`, registers such a server with Claude Code.

The entry that Claude Code writes is the command that launches the server. Whenever you begin a session in a project where the server is set up, Claude Code executes that command on your own computer, and the server keeps running until you exit Claude Code.

Where the entry is written depends on the `--scope` option:

- `local` is the default. The entry goes in `~/.claude.json` in your home folder, under the path of the current project, and only you can use it, in that one project.
- `user` also writes to `~/.claude.json`, and makes the server available to you in all your projects.
- `project` writes to `.mcp.json` in the project's root folder, so everyone who clones the project can use the server.

A plain `claude mcp add` with no `--scope` is therefore narrow. Claude won't have the server's tools when you open a different project, and a teammate who clones the repository won't have them either. Pass `--scope user` for all of your own projects, or `--scope project` for your team.

The file can also hold a secret. When a server needs an API key, `claude mcp add --env` stores that key in whichever file the scope writes to, and anyone who has the file can read it. A key saved at user scope lands in `~/.claude.json`, which is outside the repository and never gets committed with the project. Keys should stay out of `.mcp.json`, because everyone who clones the repository receives that file.